**Q: I upgraded our Zoom web app through npm last month. Can I upgrade the native Zoom SDK in our other app the same way?**

No. The SDK Upgrade Guide in the partner-built Zoom plugin, in Anthropic's knowledge-work-plugins repository, gives npm commands for the Web SDK and a separate, download-based procedure for native SDKs. The native procedure has four steps. First, download the new SDK from the Zoom Marketplace at https://marketplace.zoom.us/, which requires signing in. Second, replace the SDK files in your project. Third, update the linker or framework settings if needed. Fourth, rebuild the project. As with every Zoom SDK upgrade, the guide says to check the official changelog at https://developers.zoom.us/changelog/ before starting.